# Questions and answers: configuring the Python Agent SDK sandbox

**Where do sandbox settings go?**
They are a dict handed to the `sandbox` option of `ClaudeAgentOptions`, and those options are passed to `query()`. The call belongs inside a `try` block, because `query()` can raise, for instance when `failIfUnavailable` is set and the sandbox can't start. This fragment runs inside an `async def` function:

```python
options = ClaudeAgentOptions(
    sandbox={
        "enabled": True,
        "autoAllowBashIfSandboxed": True,
        "failIfUnavailable": True,
        "network": {"allowLocalBinding": True},
    }
)

try:
    async for message in query(prompt="Build and test my project", options=options):
        print(message)
except Exception as error:
    print(f"Session ended with an error: {error}")
```

**Can sandboxed commands be kept from overwriting a project's `.env` file?**
Yes. Add the file to `denyWrite`, inside a `filesystem` entry of the same dict, and give its absolute path:

```python
"filesystem": {"denyWrite": ["/home/user/project/.env"]}
```

**A build step talks to Docker. Is it safe to add `/var/run/docker.sock` to `allowUnixSockets`?**
Doing so bypasses sandbox isolation. The Docker API behind that socket effectively hands the sandboxed process full access to the host system. The risk extends past Docker, since `allowUnixSockets`, a macOS-only option under `network`, can open access to system services that reach outside the sandbox.

**How should the socket list be chosen, then?**
Keep it to the sockets that are strictly necessary, and understand the security implications of each one before adding it.